A developer who sees "Your browser doesn't support gallery view" or "SharedArrayBuffer is not defined" in a Zoom Meeting SDK Web app may be looking at missing cross-origin isolation. The same problem can also appear without a message, as degraded performance on certain machines or browsers. All three signs are listed as symptoms in "Web: SharedArrayBuffer and Gallery View", a reference shipped with the partner-built Zoom plugin for Claude.